**How to run the freshness check in data-consolidate**

Step 2 of the `data-consolidate` skill, part of the Claude for Manufacturing plugin, checks whether a plant's exports and connector data are current enough to join. The skill gives Claude this procedure.

1. **Record and show the dates.** Note each source's last refresh timestamp and the window it covers. The user sees these before any join is made and before any figure is given.

2. **Look for future timestamps.** A created, last-modified or transaction date later than the run time is a critical freshness finding. Either the source's clock is ahead or its data was seeded with future dates, and in both cases none of its `as_of` values can be trusted. Report it in the banner, by source, with the latest such timestamp. Give that source no "data as of" or age, and never set a window from its dates. Keep its rows and flag them `future_timestamp`. A future due, promised or delivery date is a commitment and does not trigger this finding.

3. **Refuse when windows do not overlap meaningfully.** Say so plainly, because joining them would fill the dataset with manufactured mismatches. The skill regards a stale export as the normal failure here.

4. **On partial overlap, state the dates and name exactly two choices.** The skill's example reads: "(1) narrow the join to the overlap, 2026-08-01 to 2026-08-31, or (2) wait for the next export and re-run." Offering one choice or narrowing silently is not allowed. Every total is labelled as scoped to the window, whichever option is picked.

5. **Apply the window by entity.** Only activity records are narrowed. Open commitments are kept by status and reference history by a lookback, as defined in `reference/join-keys.md`, *Date windows by entity*. The report says which kind each tab was scoped as.